Reusing an existing coordinator as a worker on another team does not work in Claude Managed Agents (beta). Say a research lead already delegates to its own searchers, and a developer adds that lead to the roster of a report-writing agent. Saving the report writer fails with a validation error, on create or on update, because the research lead carries its own `multiagent` block. It makes no difference whether that block is `multiagent_20261001` or the older `coordinator` type. Nothing is collapsed into a flat team behind the scenes: sessions allow one level of delegation only.